**After a refactor, my Claude request is rejected with HTTP 400. Which two settings are fighting?**

*Terse version: a contract-review call worked yesterday. A teammate added an output schema. Now it fails. The documents have citations on.*

The schema is the conflict. The Claude API returns a 400 error for any request that enables citations on a user-provided document and also includes the structured outputs parameter `output_config.format`. One citations-enabled block is enough to trigger it, whether it is a `document` block or a `search_result` block. The deprecated `output_format` parameter produces the same error, so check older code paths for that name too. To fix the call, either remove the format parameter and keep citations, or turn citations off on all the documents and keep the schema.